On a busy Friday, Hannah, who keeps the books for a plumbing firm, has a stack of overdue-payment reminders drafted by the Claude Small Business plugin (Pro, Max, Ultra, Team or Enterprise plan). They read well, and she is tempted to approve them all at once.

Before approving, she should check the result against something she already knows. First, she picks a customer she knows offhand and confirms that what the draft says about them matches the firm's records. Second, she scans the list for anything that doesn't belong.

Suppose she spots an invoice she knows was settled, still showing as open. That is her cue to stop and sort out the mismatch before anything goes out. The same check applies to every skill, or task instruction set, in the plugin: describe the job, let Claude pick the skill, verify, then approve.